**My Claude Desktop Code tab has the prompt box right in the center of the window, and I'd like this session to work on an isolated copy of my Git repo. I sometimes have more than one folder attached, too. What do I click?**

You want **Worktree**, which gives the session its own Git worktree. With the centered prompt box, open the **Runs on** menu before starting the session and turn on **Worktree** at the bottom.

When several folders are involved, select **Branch** in the **Runs on** menu, pick the folder you want isolated, and turn on **Worktree** at the bottom of that folder's branch list.

A saved local or SSH environment can hide the **Runs on** menu. In that case, set **Worktree** as that environment's default instead.